**Checking that the right certificate was uploaded**

After registering a CA certificate for her brewery group's MCP tunnel, Paloma wants proof that she sent the intended file. Her notes list its SHA-256 fingerprint in capital letters, and a plain text comparison reports a mismatch.

The value to compare against is `fingerprint` in the Claude Admin API's `BetaOrganizationTunnelCertificate` object. It is the certificate's SHA-256 fingerprint as a lowercase hex string:

```json
"fingerprint": "9f86d081884c7d659a2feaa0c55ad015a3bf4f1b2b0b822cd15d6c15b0f00a08"
```

Paloma converts her noted value to lowercase before comparing the two strings.

The object is returned by Create Tunnel Certificate, `POST /v1/organizations/tunnels/{tunnel_id}/certificates`, a beta endpoint that requires `anthropic-beta: mcp-tunnels-2026-05-19`. That endpoint is deprecated and will be removed after a migration window; new integrations should use `/v1/tunnels` on the Claude API.